The continuation of a prefilled `Assistant` turn contains only new text. On the Claude API, a prefill is the opening that the developer writes for Claude's reply, and Claude's response resumes after it without repeating it. The complete output is therefore the prefill first and the response second:

```text
prefill:   <metric name=
response:  "total_revenue">$842,567.00</metric>
together:  <metric name="total_revenue">$842,567.00</metric>
```

This holds for Claude models that support prefilling. Claude 4.6 and later models and Claude Mythos Preview are not among them.